**A block that lists only subagents can still start runs**

Consider this Python SDK value for a Claude Managed Agents (beta) agent, which declares a roster of delegates and nothing else:

```python
multiagent={
    "type": "multiagent_20261001",
    "subagents": {"type": "enabled", "predefined_agents": [{"type": "self"}]},
}
```

That agent is able to start workflow runs, in which the server runs many agents in phases in the background. The reason is the missing `workflows` member, which defaults to enabled on `multiagent_20261001` (a type not accepted on Amazon Bedrock). Adding `"workflows": {"type": "disabled"}` switches dynamic workflows off, and `"workflows": {"type": "enabled"}` states the on setting outright.